Failed attempts from `errors.jsonl` and `status:truncated` rows receive the same treatment in a hillclimb eval report: they are counted for the version they belong to but excluded from its means. The counts consist of an overall number, a per-class breakdown and a number for truncated rows, in the shape `{ total: number, by_class: { [cls]: number }, truncated: number }`. The hillclimb/v2 `state.json` stores this object as `errors` on the `Variant` describing that version.